**Primary owner here. If I make the key myself, do the Compliance API scopes automatically span our linked organizations?**

Your role isn't what settles it; the place of creation is. On a new Enterprise Admin API key, Compliance API scopes such as `read:compliance_user_data` or `read:compliance_activities` reach all linked organizations only when you create the key at admin.claude.com. Linked organizations are the Claude Enterprise organizations held by the same parent organization. A new key created anywhere else doesn't get that reach, even though a primary owner can select any scope. Also check that the Compliance API is on, since these scopes work only while it is.